Escalation policies for Claude Opus 5.5, in which failed tasks are re-run at `high` effort, differ in cost according to the effort of the first pass. On Anthropic's SWE-bench Pro subset, `medium` first and then `high` on its failures solved 96.0% to 97.1% for about $0.24 USD. Starting at `high` and re-running its own failures at `high` solved 96.9% for $0.31 USD. Both were more expensive than starting at `low`, which cost about $0.17 USD.